A hotel group keeps two Anthropic organizations under one parent organization: one for its booking assistant and one for its staff scheduling tool. The booking team attaches its own encryption key. The scheduling team then expects to see records of Anthropic staff viewing its content too, on the theory that siblings share the setting.

Those records come from Access Transparency, which writes an `anthropic_access` activity to the Compliance API Activity Feed for each human view of covered content by an Anthropic employee. Attaching a customer-managed encryption key (CMEK) can turn the feature on, but the effect doesn't extend to other organizations under the same parent organization.

The booking team's key therefore leaves the scheduling organization unchanged. To have Access Transparency enabled for its whole organization, the scheduling team contacts its Anthropic account representative, and Anthropic reviews eligibility.